**Q: I've seen generated design docs describe an architecture we don't actually run. What should I hook up in Claude Cowork to avoid that? Also, we track design reviews in Notion. Is that required or supported?**

Connect GitHub. With the GitHub connector, Claude reads the relevant code and your past architecture decision records (ADRs), so the proposal refers to the system as it actually is. Notion is supported but optional for this workflow. If you add the Notion connector, Claude can pull your RFC template from it and publish the draft into your design-review database. Each tool needs its own connector, and you decide the permissions and access for both.